Seconds after launch, a CloudFormation deploy for a wedding-planning app's new bucket quits with an error mentioning `Fn::Select`. The developer worries about half-built resources left in the account.

There are none. When deploying Amazon S3 customer-owned storage for Enterprise Frontier Safeguards (EFS, in beta) on Claude Platform, an immediate stop with an `Fn::Select` error means the stack's name and `RoleDigest`, the value that appears in role names like `anthropic-efs-<RoleDigest>-`, don't match. Nothing changed. The fix is to copy the command from the Claude Console's **Connect storage** dialog and run it exactly as shown.

One case is different. If the failed command was updating an existing stack that has another name, keep that stack as it is and contact your Anthropic account team.